Priya has just taken over support for a tutoring platform whose video lessons run on Zoom Video SDK. Two tickets land on her first morning. A school administrator wants to know how to give one teacher a seat on the video product, and a developer complains that something working fine for one customer does nothing on another customer's account.

Both tickets match the common forum questions covered by the Video SDK licensing reference in the Zoom Plugin for Claude, a partner-built plugin in Anthropic's knowledge-work-plugins GitHub repository. The reference, titled "Video SDK Licensing and Account Prereqs", lists them as "How do I assign a Video SDK license to a user?" and "Why does Video SDK feature X not work on this account?" It sits at `partner-built/zoom-plugin/skills/video-sdk/references/licensing-and-entitlements.md` and answers both questions through account checks and admin guidance.